**I've wired up a few connectors before. I recall Claude's Jitter connector having a batch version of its search tool plus something for screenshots. Do I have that right?**

Yes, the tool names match your memory. The Jitter connector's tool list in the Claude marketplace includes both `searchConf` and `searchConfBatch`, and it has `screenshotNode` as well. Two other camelCase names on the list are `applyConf` and `getEditorApiReference`. The listing gives these five as names only, with no parameters or per-tool descriptions. Separately, its summary of what Claude can do in the Jitter motion design platform mentions browsing, inspecting and editing existing files and animations, and capturing screenshots of artboards or layers to preview results.